**Q: Does `allowedAdminConsoleOrgUUIDs` only take Enterprise Admin Console org IDs? We also have a claude.ai organization that delivers server-managed settings.**

It depends on the Claude Code version. The managed key arrived in v2.1.336 to list the Enterprise Admin Console organizations whose settings a machine accepts at sign-in. From v2.1.337 onward, you should also add the UUID of every claude.ai or Claude Console organization whose server-managed settings you want applied in full on that machine.

In your case, on v2.1.337 or later, write the value as an array holding the Enterprise Admin Console UUIDs and the claude.ai organization's UUID. The key still doesn't limit who can log in through claude.ai or Claude Console.